**Where do I find token counts for the attempt that got declined, as opposed to the one that answered?**

Read `usage.iterations`. With Claude's server-side fallback (Messages API beta, `server-side-fallback-2026-07-01`), that array lists every attempt separately. Here is an example, trimmed of its cache fields and with a placeholder fallback ID:

```json
"usage": {
  "input_tokens": 412,
  "output_tokens": 264,
  "iterations": [
    { "type": "message", "model": "claude-opus-5-5",
      "input_tokens": 535, "output_tokens": 0 },
    { "type": "fallback_message", "model": "FALLBACK_MODEL_ID",
      "input_tokens": 412, "output_tokens": 264 }
  ]
}
```

The declined `claude-opus-5-5` attempt, of type `message`, shows 535 input tokens and 0 output tokens. The `fallback_message` attempt shows 412 and 264, which match the top-level `usage.input_tokens` and `usage.output_tokens` in this response. Each attempt is billed at its own model's prices.